What makes Claude Managed Agents into self-learning systems? One Code with Claude session answers with two things: memory and dreaming. Alongside that claim, the talk goes through the design considerations that apply to memory architectures. The place where Anthropic sets out both the self-learning framing and those architecture considerations is the Code with Claude session on memory and dreaming.